A developer of a language tutoring app has been handed a flag string for a beta Claude API feature and needs the smallest C# program that switches it on. She started sketching her own header-handling code before checking what the SDK offers.

The Anthropic C# SDK takes the flag in the `Betas` property, a list of beta flags on the beta request:

```csharp
using System;
using Anthropic;
using Anthropic.Models.Beta.Messages;

AnthropicClient client = new();

var response = await client.Beta.Messages.Create(new MessageCreateParams
{
    Model = "claude-opus-5-6",
    MaxTokens = 4096,
    Betas = ["<beta-flag>"],
    Messages = [ new BetaUserMessageParam { Content = "..." } ],
});

Console.WriteLine(response);
```

She replaces `<beta-flag>` with her flag string and `...` with the learner's message. One detail matters when adapting non-beta code: user messages on this path are `BetaUserMessageParam` objects, which take the place of `UserMessageParam`.